**One subscription for writing and for terminal coding**

Someone who writes, researches, and analyzes in a chat app and also wants to hand complex coding work to an AI from a terminal can do both on a single individual Pro, Max, or Ultra subscription. The writing, research, and analysis happen in Claude, available on the web and in desktop and mobile apps. The tool that brings Claude models into the terminal or a supported IDE, with the person retaining transparency and control over delegated tasks, is Claude Code.